**Q: What do we give up on models by choosing Claude Platform on AWS over the direct Claude API? Thinking launch delays, smaller context, that kind of thing.**

On those two points, expect parity. A new Claude model typically launches on Claude Platform on AWS the same day it launches on the first-party Claude API. "Typically" describes the usual pattern and isn't a guarantee for every release.

The context window is identical on both platforms for any given model. Limits are set per model, so look up the figure for the one you use, such as Claude Sonnet 5.6 or Claude Haiku 5.5, and it holds in both places.

If the delay you have in mind comes from Amazon Bedrock, that offering is operated by AWS and follows its own release schedule, whereas Anthropic operates Claude Platform on AWS.